**I set `workflows` to null to switch dynamic workflows off, but they're enabled. What did I get wrong?**

Inside the `multiagent` block of a Claude Managed Agents agent (beta), null means "reset this setting to its default", not "disable it". With the `multiagent_20261001` type, dynamic workflows, one of the ways an agent hands work to other agents, default to on. Nulling `workflows` therefore enables them. This Python update turns them on:

```python
agent = client.beta.agents.update(
    agent.id,
    multiagent={"type": "multiagent_20261001", "workflows": None},
)
```

The same reset technique works for any single setting in the block: give it a null value and it returns to its default. Placement matters too. A null on one setting inside the block resets only that setting, while `"multiagent": null` clears the whole block.